Mei is a contractor who has taken over a client's plugin for Claude Code. The handover notes say to test the plugin from the terminal before any release, but they don't say what settings the test command accepts. She would rather not guess at flags.

The command in question is `claude plugin eval`, which runs a plugin's eval suite, its collection of test cases, against Claude Code and returns scored, reproducible results as JSON and an HTML report. Its options can be seen by adding `--help`:

```
claude plugin eval --help
```

This is the route that the claude.com changelog entry for the command gives for finding the options. Mei runs that line first, reads what `claude plugin eval` accepts, and then sets up her test run from what it shows.